**Code review dispute: my teammate wrote `"effort": {"type": "high"}` in a Managed Agents config and I flagged it as a bug, since effort should be a string. Who's right?**

Your teammate's version is valid, and so is yours. In Claude Managed Agents, the `effort` field inside an agent's `model` object accepts two shapes. One is a level string: `low`, `medium`, `high`, `xhigh` or `max`. The other is an object that names the level under `type`. These two `model` values both request high effort:

```json
{"id": "claude-opus-5-6", "effort": "high"}
```

```json
{"id": "claude-opus-5-6", "effort": {"type": "high"}}
```

The response to an agent create or update echoes `effort` in object form, so the object is the shape that comes back whichever one you sent.